# Practice Problems: Priority Tier Capacity on Claude Opus 4.7

These problems assume an organization with an existing Priority Tier commitment for `claude-opus-4-7` on the Claude API. Service tiers are legacy, and such commitments can no longer be purchased. A burndown rate is the amount of committed capacity that one token consumes, and the rates reflect the relative pricing of each token type.

| Token type | Capacity used per token |
| --- | --- |
| Cache read | 0.1 |
| Cache write, 5-minute TTL (time to live) | 1.25 |
| Cache write, 1-hour TTL | 2.00 |
| US-only inference (`inference_geo: "us"`) on Claude 4.6 and later models, input or output | 1.1 |
| All other input or output | 1 |

**1.** A request without US-only inference reads 20,000 tokens from the cache, writes 4,000 with a 5-minute TTL, sends 1,000 ordinary input tokens and generates 800 tokens. What does it consume?

*Input: 2,000 + 5,000 + 1,000 = 8,000. Output: 800.*

**2.** An uncached request with `inference_geo: "us"` has 3,000 input and 500 output tokens.

*Input: 3,300. Output: 550. The 1.1 rate matches the 1.1x pricing of US-only inference on Claude 4.6 and later models.*

**3.** With 10,000 Priority Tier input tokens left in the minute, a request writes 6,000 tokens to the cache with a 1-hour TTL. Which tier handles it?

*The write counts as 12,000. Priority Tier assignment needs sufficient input and output tokens per minute, so the request proceeds at standard tier.*

**4.** Priority Tier capacity is plentiful, but serving a request would exceed the regular rate limits.

*It is declined. Priority Tier requests pull from both the committed capacity and the regular rate limits.*